Owen runs a small bakery and uses a paid Claude plan to draft supplier emails and rework his costings. He sent his first message at 6:00 in the morning, ran out at 9:30, and now wonders whether he must wait five hours from the moment he was stopped. He doesn't. Claude's five-hour limit controls usage within a five-hour period that begins when the first message is sent, and the limit resets in full five hours after that. For Owen the period began at 6:00, so the reset arrives at 11:00, and he can use Claude again then. Paid plans also have weekly limits, which run on their own schedule. Verified Ultra accounts are the exception to the five-hour limit and don't have one.